Authors building slash commands for a Claude Code plugin can study 10 examples written specifically for plugins. Some show environment-aware commands or commands with validated input, and others show integration with agents and skills or workflows spanning multiple components. Configuration-driven deployment, template-based generation, multi-script workflows and simple commands with scripts are also represented. These examples are in plugin-commands.md, part of the command-development skill in the plugin-dev toolkit.